**Q: We're on Claude Enterprise. Is there one setting that gets chat, Claude Code and Cowork under our BAA with Anthropic?**

Yes. The unified HIPAA configuration is an organization setting on Enterprise plans that lets your Business Associate Agreement (BAA) with Anthropic cover these under one configuration:

- Chat
- Claude Code (local mode), meaning the terminal and the Code tab of Claude Desktop
- Cowork (local mode) in Claude Desktop
- Unified Claude, which combines chat and Cowork
- Claude Code cloud sessions, such as Claude Code on the web
- Scheduled tasks that run in the cloud
- Remote Control

The last four are covered only after the configuration is applied and an Owner has the feature turned on. Not every feature is included; Cowork in the cloud, for example, is left out.